Marisol maintains a lab automation app in which Claude starts long simulations through a tool she wrote. Her app already reports a simulation as still in progress and delivers the numbers later. Her question is what Claude should do once it has finished every other task and the numbers haven't arrived yet.

The answer is the `wait_20261101` tool. On Anthropic's Messages API, a developer using async tools adds `wait_20261101` to `tools`, the list of tools offered to Claude, so that Claude can wait when it has nothing else to do.

Async tools are the feature Marisol is relying on: her app replies to Claude's call with a tool result marked `"status": "running"` and sends the final result in a later message. They work with Claude Opus 4.8 and newer models and aren't available in batch requests, or to some organizations and platforms.